Marisol runs a four-person translation agency and has just started using Claude. She types a question now and then but suspects that she is missing most of what it could do for her and her colleagues. She wants worked examples to browse, not another blank chat box.

Claude Academy has a page for this at academy.claude.com/use-cases. It collects practical examples of using Claude across research, writing, coding, analysis, and everyday tasks. The examples are meant for people who work solo and for people who work with a team, so the page suits Marisol's own desk work as well as the agency's shared projects. She opens the address in a browser, looks for a task close to one she already does, such as writing or research, and starts from that example.